**One slash command for a workflow that needs several plugin parts**

Some workflows in a Claude Code plugin are complex enough to draw on more than one capability, such as a script, an agent, a skill and a template. For that situation, the plugin-dev plugin's command-development skill recommends a single command that coordinates those components. Its reference file `plugin-features-reference.md`, in the anthropics/claude-plugins-official repository, calls these multi-component plugin commands and lists them among the ways a command integrates with plugin components.